**What JSON do I send to turn on the advisor?**

*I want my Claude API request to consult a stronger model for planning. What does the tool entry look like?*

Declare the server-side advisor tool (beta) with a type, a name and a model:

```json
{
  "type": "advisor_20260301",
  "name": "advisor",
  "model": "claude-opus-5-6"
}
```

The `type` is `advisor_20260301` and the `name` is `advisor`. The `model` value in this definition picks the advisor, the higher-intelligence model that gives guidance mid-generation, which is Claude Opus 5.6 in this example. It does not pick the model doing the main work. That one, called the executor, comes from the top-level `model` on the request.